Combining Enterprise Frontier Safeguards (EFS, in beta) with other Anthropic access programs works in some cases and not in others. The Cyber Verification Program can be used together with EFS. Some other access programs can't. For that reason, an applicant should tell its Anthropic account team or Anthropic support which programs the company's organizations use.